A session can call a host on a private address inside your network, yet a request to a link-local address, a known cloud metadata address, or a loopback address on the proxy's machine is turned away. Other special-purpose ranges are turned away as well, among them `198.18.0.0/15` and NAT64, 6to4, and Teredo, the IPv6 ranges with an IPv4 address embedded. This split between reachable private ranges and refused special-purpose ranges is built into the self-hosted Agent Proxy for Claude Code.